**Briefing: the "NSDAP Archiv - DER SPIEGEL" plugin for Claude**

"NSDAP Archiv - DER SPIEGEL" is a plugin listed in the Claude marketplace on claude.com, at https://claude.com/marketplace/plugins/nsdap-archiv-der-spiegel. NSDAP refers to the Nazi Party, and the listing sums up the plugin's purpose in one line: "Search for NSDAP party members". An "Add to Claude" link on the listing, which opens in a new tab, is offered for adding the plugin to Claude.

**Background.** According to the listing, DER SPIEGEL has made the Nazi Party membership records searchable.

**Audience.** The listing speaks to people who are researching their own family history. It opens with a personal question: "Was your grandfather a member of the Nazi Party, the SS, or the Waffen-SS?" Two more questions follow. One asks what such a membership tells the reader, and the other asks how the reader can dig deeper into the family's history.

**Tools.** The plugin provides four tools, which the listing gives by name in this order:

1. `answer_background_question`
2. `get_feedback_contact`
3. `get_membership_record`
4. `search_membership_records`

Two of the four names, `search_membership_records` and `get_membership_record`, refer to the membership records themselves. The other two names refer to background questions and to a feedback contact.